**Q: srt-proxy deny verdict: which status codes can I return, and is the upstream contacted?**

Any `status` from 400 to 599 is allowed, and the upstream is not contacted. In version 1 of the decider protocol for `srt-proxy`, the standalone HTTP proxy of Anthropic Sandbox Runtime, the decider is the separate process that rules on every request. Its `deny` verdict makes the proxy answer the client with the chosen `status` and an optional `reason`, and nothing is dialled. This verdict refuses request 7 with a 451:

```json
{"t":"verdict","id":7,"action":"deny","status":451,"reason":"not here"}
```